**Adding one domain re-prompted the team**

A network administrator adds a package mirror to the list of domains that the Claude Code sandbox may reach. Developers on API keys are promptly asked to approve company settings again, which surprises him because he understood that list needed no consent.

By itself, `sandbox.network.allowedDomains` doesn't require approval. His server-managed settings (central configuration on Claude for Teams and Claude for Enterprise) also contain `sandbox.network.tlsTerminate`, however. An approval for that setting, or for `sandbox.credentials`, also covers the `sandbox.network.allowedDomains` entries in the same delivered settings, because both settings act on that allowlist.

Consequently the security approval dialog reappears whenever an administrator adds or removes one of those entries. When either setting is approved in his policy, he should treat each allowlist edit as a change that users in approval-asking sessions will see.